Best-of-N verification detects possible hallucinations through repetition. The developer runs Claude through one prompt multiple times and compares what comes back. Inconsistencies across the outputs could indicate hallucinations, meaning text that is factually incorrect or inconsistent with the given context. A mismatch is a possible indicator and not proof. The technique belongs to the advanced group, and critical information should be validated regardless of what the comparison shows.